Priyanka reviews outbound traffic for a software consultancy. Claude Cowork limits network access with an allowlist, and she worries that a security agent placed in Cowork's sandbox will have no way to reach its vendor and will sit there silent.

The allowlist doesn't confine the agent. With the endpoint detection and response (EDR) sensor integration, in beta for Team and Enterprise plans on Claude Desktop, the sensor installed in the local Cowork virtual machine (VM) connects to the vendor's cloud and reports activity the same way it does from the rest of the computer. It can send telemetry and data out of the VM, outside the Cowork network allowlist.

Priyanka should also record this behavior in her traffic review, because the allowlist doesn't describe everything that can leave the VM once a sensor is installed. The sensor's data goes to the EDR vendor.